**The `Agent` tool name**

`Agent` is the name of the built-in tool in the TypeScript Agent SDK whose output is the result from a subagent, typed as `AgentOutput`. The tool used to be called `Task`. That earlier name has not been dropped: it is still accepted as an alias for `Agent`, on the condition that the tool is available to the session.